**Q: If I give the daily-brief agent twice as many channels and repos, I should plan on paying twice as much per run, shouldn't I?**

Not according to the authors' tests. In the daily-brief Managed Agents quickstart (anthropics/claude-quickstarts), the authors found that doubling the number of sources, the Slack channels and GitHub repositories the agent reads, added roughly a third to a run's cost rather than doubling it. They ran those tests before the default model moved to Claude Sonnet 5.5, so confirm with your own runs; `scripts/run.sh` prints each run's cost. To trade depth for cost, change `model:` in `agents/daily-brief/agent.md`.